A control at a solar installation company reads as failed, with no measured value beside it and no stored event saying that anyone marked it failed. The developer wants to start a waiting period but is unsure which date it begins on.

This is row 11 of the daily Security posture check in Claude Platform's Compliance API: `status` is `failed`, `current_value` is `null`, and the store lacks an attestation as `control_failed`. Read the Activity Feed again, and store and flag a placeholder (a stand-in for the missing activity) only if nothing arrives within 15 days. For row 11, those 15 days count from the first run that shows the `status`, so the checker must record that run's date. Row 10 differs, since its wait counts from `attested_at`. On the first run for the organization, store the placeholder at once, with no review.